**Finance wants me to justify our Claude Enterprise bill. I planned to send them the monthly total. Enough?**

A lone total tends to prompt only the question of whether it can be lower. Pair the spend with the work it went toward, and answer three questions in order.

1. **How much are we spending?** A trend says more than a total, and a view by team says more than an organization-wide average.
2. **What is it going toward?** Smart reports show workstreams and kinds of output. Surveys show what members say changed for them.
3. **Does this spend make sense for us?** That judgment is yours and can differ by team.

With unified Claude, which combines chat and Claude Cowork, the mix of work may take time to settle, so make a specific person or team responsible for regular reviews.